**Where a tunnel's existing CA may be stored**

So that setup can keep a certificate authority (CA) your Claude Enterprise MCP tunnel already has, the place that may hold it needs to stay intact across a rerun. For Docker Compose that place is `data/`; for Helm and Argo CD it is the `mcp-tunnel` Secret. Don't delete either one. Helm users who must uninstall a failed first install can run `helm uninstall mcp-tunnel -n mcp-tunnel`, since the Secret remains afterward.